**Q: Hi! I've got creating roles in Zoom Contact Center figured out, but now I need to give a role to someone, take it away, and see who has it. What scopes am I looking for?**

Role membership has its own set of OAuth scopes, separate from the ones for managing the role itself. The granular scopes reference in the partner-built Zoom plugin for Claude (Anthropic's knowledge-work-plugins repository) lists three:

- Assign a role uses `contact_center:write:role_user:admin`.
- Unassign a role uses `contact_center:delete:role_user:admin`.
- List users of a role uses `contact_center:read:list_role_users:admin`.

Assigning and unassigning act on the `role_user` resource, whereas Create a role is listed under `contact_center:write:role:admin`, on the `role` resource.